# Review comments: JSON verdicts from an async security scan

The pull request adds async tools to a Python service that asks `claude-opus-5-6`, through the Claude Messages API, for a structured JSON verdict. The `scan_repo` tool is answered at once with a running result (`status: "running"`), its findings follow as a late result, and the wait tool is declared so that Claude can pause.

```python
verdict = json.loads(response_text)
publish(verdict)
```

**Comment 1, blocking.** Structured outputs are supported with async tools, but valid JSON doesn't prove that the scan finished, because Claude can end its turn while a call is running. Either add a schema field that states whether the work is finished, or consult the service's own record of running calls:

```python
verdict = json.loads(response_text)
if not running_calls:  # tracked by our application
    publish(verdict)
```

**Comment 2.** The first request sets a `tool_choice` of `any` and assumes that `scan_repo` will be called. The wait tool counts as one of the request's tools, so `any` can pick it too. A `tool_choice` of `tool` names a specific tool, and the wait tool is among those it can name. Forcing works only where the model and the thinking setting allow forced tool use, so verify both.

**Comment 3.** The config enables the advisor tool. Every request here includes the wait tool, so the advisor's `model` must support async tools. If it doesn't, expect a 400 error.

**Comment 4.** The size check should use token counting on the complete request. Counting follows the same rules as a Messages request and includes the wait tool, the text that the API adds to results, and any call that Claude still receives after a compaction summary.